**So our press went down about twenty minutes ago and all we have is last night's maintenance export. My guess is the real problem for Claude's breakdown diagnosis is that the data's stale, yes?**

Yes. The breakdown-diagnosis skill in Claude for Manufacturing says that freshness is what actually changes when no CMMS (maintenance management system) connector is live. In its words, "A breakdown is a real-time event and a nightly export is not." For a machine that stopped twenty minutes ago, the latest tickets, which are often the most relevant ones, have not reached the data yet. The skill instructs Claude to state this openly so that the history does not look current when it isn't.